React 18, TypeScript, Vite, Parcel, Tailwind CSS and shadcn/ui together form the set of frontend technologies that one Anthropic skill uses for multi-component claude.ai artifacts. Among these six, Parcel is the tool assigned to bundling. The skill that combines them is web-artifacts-builder, which lives in its own folder in the anthropics/skills GitHub repository and is meant for complex artifacts rather than simple single-file ones.